A client service associate has just been handed a family she has never met. She wonders which background details to collect so that the lead adviser is ready for the next meeting.

Step 1 of the `client-review` skill, called Client Context, supplies the list. The skill is part of the `meeting-prep-agent` plugin in Anthropic's `anthropics/financial-services` GitHub repository, and it tells Claude to gather or look up:

- the client name and household members
- account types: taxable, IRA, Roth, 401(k), trust, etc.
- total AUM (assets under management) across accounts
- the Investment Policy Statement (IPS), with its target allocation, risk tolerance and constraints
- life stage: accumulation, pre-retirement, retirement or legacy
- the last meeting date and any outstanding action items

Later steps draw on these details. The allocation review, for example, compares current holdings with the target and uses the IPS rebalancing threshold.